Whether to edit by hand or ask Claude depends on the size of the change to a Claude design system, a beta feature on Pro, Max, Ultra, Team and Enterprise. To correct a token value, reword the overview or adjust a note, make the edit on the design system's page, where those three kinds of change are saved while you work. Fonts and assets are editable there too. A new theme or a change to a component's code is a larger job, and for that you write a request in the conversation that sits next to the page.